**Half a reply on screen and no timeout firing (PHP streaming)**

Half of a streamed Claude reply has printed, nothing more comes, and the configured timeout stays silent. That matches how `createStream()` works in the Claude API PHP SDK: Guzzle's `'timeout'` covers only the period before the response starts. A pause after that point needs a second Guzzle option. Error handling has to account for its origin too, since the failure it produces comes from the HTTP client and not from the SDK. The option to add to the Guzzle client is `'read_timeout'`.